`permissionDecision: "deny"` lets a Claude Code `PreToolUse` hook, which runs before a tool call executes, cancel that call and explain why. The hook exits 0 and prints this JSON to stdout:

```json
{
  "hookSpecificOutput": {
    "hookEventName": "PreToolUse",
    "permissionDecision": "deny",
    "permissionDecisionReason": "Use rg instead of grep for better performance"
  }
}
```

Claude Code then cancels the tool call and feeds the text of `permissionDecisionReason` back to Claude.